During review of an SDK upgrade for a hiking-trail guide, one reviewer asks whether this line must be rewritten before merging:

```python
r = client.messages.with_raw_response.create(...)
data = r.http_response.json()
```

It does not have to be. In 0.x of the `anthropic` Python SDK, `.with_raw_response` returned a `LegacyAPIResponse`, which offered JSON and iterators only through the underlying `r.http_response`, as in `r.http_response.json()` or `r.http_response.iter_bytes()`. That route still works in 1.x, so changing it is optional.

For new code, the 1.x classes `APIResponse` and `AsyncAPIResponse` expose these readers directly: `r.json()`, `r.iter_bytes()`, `r.iter_text()` and `r.iter_lines()`. On a sync client the shorter form is `data = r.json()`. On an async client it is `data = await r.json()`, and byte iteration is written `async for chunk in r.iter_bytes():`.